Naledi wants Claude to build and test her web app in isolation on her Mac, with shell commands approved automatically and a local dev server able to start. She is unsure where such settings go in Python.

In the Python Agent SDK, they go in a plain dict passed through the `sandbox` option of `ClaudeAgentOptions`, which is then given to `query()`. Here `enabled` turns the sandbox on, `autoAllowBashIfSandboxed` auto-approves Bash commands, and `allowLocalBinding` lets processes on macOS listen on ports and connect to localhost. The `try` block matters because `failIfUnavailable` makes `query()` raise when the sandbox cannot start.

```python
import asyncio
from claude_agent_sdk import query, ClaudeAgentOptions

sandbox_settings = {
    "enabled": True,
    "autoAllowBashIfSandboxed": True,
    "failIfUnavailable": True,
    "network": {"allowLocalBinding": True},
}

async def main():
    try:
        async for message in query(
            prompt="Build and test my project",
            options=ClaudeAgentOptions(sandbox=sandbox_settings),
        ):
            print(message)
    except Exception as error:
        print(f"Session ended with an error: {error}")

asyncio.run(main())
```